**What exactly does a turn span measure?**

*Given the name, I take an OpenTelemetry turn span's duration to be the full start-to-finish time of a turn. I'm about to chart it that way for Claude Managed Agents sessions that use async tools. Correct?*

The name suggests that, but the unit is smaller. For sessions with async tools in the Claude Managed Agents beta (`managed-agents-2026-04-01`), a turn span covers one period of the `running` status, which is not necessarily the whole turn. A turn that goes idle at `requires_action` has more than one turn span, and each of them represents only one of that turn's `running` periods. Label the chart as the length of a `running` period, because a single span's duration can be just part of a turn.